**Q: Can an agent in Claude Managed Agents get into a third-party MCP server as itself, with a token tied to that agent?**

Yes, through workload authorization grants. They let an agent in Claude Managed Agents obtain an access token for an MCP server using its own identity. Anthropic sends a grant, a short-lived JSON Web Token that identifies the agent and its organization, to the OAuth token endpoint of the authorization server behind that MCP server. The authorization server verifies the grant and returns an access token.

The feature is in beta and available by request. If you run the MCP server and its authorization server and want to test them, request access through the form at https://claude.com/form/workload-authorization-grants.